**Code Review: what it is**

Code Review is a service hosted by Anthropic that reviews GitHub pull requests through the Claude GitHub app. The reviews run on Anthropic's infrastructure, which leaves a team with nothing to build and nothing to host. After it is enabled from the Claude Code admin settings, it begins posting findings on pull requests as inline comments. Code Review is available on Team and Enterprise plans.